**Pairing session: cleaning up a Claude API summarizer written in TypeScript**

A junior developer shared this ESM `.ts` file, which uses `@anthropic-ai/sdk`, and said that it neither compiled nor ran.

```typescript
const client = new Anthropic({ apiKey: "your-api-key" });
const notes = fs.readFileSync(path.join(__dirname, "notes.txt")).toString();

const response = await client.messages.create({
  model: "claude-opus-5-6",
  max_tokens: 16000,
  messages: [{ role: "user", content: `Summarize: ${notes}` }],
});
console.log(response.content[0].text);
```

"Start at the bottom," her colleague said. "`response.content` is `ContentBlock[]`. That's a discriminated union, several block shapes separated by their `.type` field. TypeScript rejects `content[0].text` until you narrow."

She rewrote the last line:

```typescript
for (const block of response.content) {
  if (block.type === "text") console.log(block.text);
}
```

"What about the crash?" she asked. "It says `ReferenceError: __dirname is not defined`."

"ES modules don't have `__dirname`, and they don't have `__filename` either. Either name throws at runtime. Where does `notes.txt` live?"

"It's in whatever folder I run the command from."

"Then you want a read relative to the working directory, so pass the bare path: `fs.readFileSync("./notes.txt")`. If the file sat beside the script, you would compute the folder with `const here = path.dirname(fileURLToPath(import.meta.url))` and join onto `here`."

He pointed at the first line next. "Is there a reason this program has to be handed one particular key?"

There was none. He explained that the `apiKey` option is meant only for cases where a specific key must be injected. On her laptop she replaced it with `new Anthropic()`, which picks up credentials from the environment.